A developer at an energy company is writing tests for a job that changes Claude's settings in Slack workspaces. He has covered permission failures and now needs the "not found" and "conflict" cases.

For the Claude API's beta Update Slack Workspace endpoint, which changes Claude Tag settings through `POST /v1/organizations/claude_tag/slack_workspaces/{id}`, three codes belong to those cases:

- HTTP 404 with `environment_not_found`
- HTTP 404 with `slack_channel_set_up_environment_not_found`
- HTTP 409 with `slack_channel_set_up_settings_conflict`

Each code is the value of `error.details.error_code` in the response body. Two of them share status 404, so his tests should assert on the code and not only on the status. The endpoint can also return the Claude API's general HTTP errors, which deserve a test of their own. If any value is refused, no setting in that request is stored.